**Worked Example: An Approval Letter Template**

Suppose a payer that uses the Prior Authorization Review skill, a Claude Code skill in the anthropics/healthcare repository, wants its own Medicare approval letter. It creates a new file, customizes the letterhead, formatting and content, adds the supported placeholders and saves the result under a descriptive name such as `medicare_approval_letter.txt`. Markdown (`.md`) or another text-based format would also work. The body below the letterhead could read as follows.

```
Date: [DATE]
Provider: [PROVIDER_NAME] (NPI [PROVIDER_NPI])
Member: [MEMBER_NAME], ID [MEMBER_ID], born [DOB]

Service: [SERVICE_DESCRIPTION]
Procedure codes: [CPT_CODES]
Diagnosis codes: [ICD10_CODES]
Policy: [POLICY_ID], [POLICY_TITLE]

Authorization number: [AUTH_NUMBER]
Valid from [VALID_FROM] through [VALID_THROUGH]
```

The skill replaces each bracketed placeholder automatically. The first two blocks hold the eleven placeholders common to all letters. `[DATE]` becomes the current date and `[DOB]` the date of birth, both as MM/DD/YYYY. `[CPT_CODES]` is filled with CPT/HCPCS procedure codes and `[ICD10_CODES]` with diagnosis codes, comma-separated in each case. `[POLICY_ID]` and `[POLICY_TITLE]` supply the identifier and the title of the coverage policy.

The last block holds the three placeholders that belong to approval letters only. `[AUTH_NUMBER]` is the generated authorization number, while `[VALID_FROM]` and `[VALID_THROUGH]` are the start and end dates of the authorization in MM/DD/YYYY format.

To compare the layout with a sample approval letter format, the payer can open `Medicare_PA_Approval_Letter.pdf` in `prior-auth-review-skill/assets/`.